**Updating `agent.tools` and `agent.mcp_servers` on a session**

`agent.tools` and `agent.mcp_servers` are the fields of a Claude Managed Agents session (beta) that can be updated mid-session without creating a new agent version. The update can include permission policies and per-tool web settings such as domain filters. Its effect is session-local: the underlying agent is not modified. Java and PHP spell the second field `agent.mcpServers`, C# uses `Agent.Tools` and `Agent.McpServers`, and Go uses `Agent.Tools` and `Agent.MCPServers`.